**The `user_profile_billing_not_authorized` error**

`user_profile_billing_not_authorized` is what the Claude API returns for requests that bill a customer after the app's Claude Platform OAuth (beta) connection to that customer has ended. The connection is what lets the app bill the customer's Claude organization. When it ends, its tokens stop working as well. One exception applies: an access token from a connection approved with the deprecated `org:billing_attribution` scope might work until it expires.